# Code review: a Create Session body for Claude Managed Agents on Amazon Bedrock

This Python dictionary is part of a body sent to the beta endpoint `POST /anthropic/v1/sessions`.

```python
body = {
    "agent": agent_id,
    "title": ticket_text,
    "role_arn": config.get("role_arn", ""),
    "execution_identity": identity,
    "working_directory": "/mnt/workspace/../data",
    "resources": [
        {"type": "sandbox_path", "path": "/data/{session_id}/input"}
    ],
}
```

**`role_arn` has two defects.** The field names the IAM role in your account that the session runs as, in up to 2048 characters. It is the older name for `execution_identity`, and every rule of that field applies to it. Sending both fields fails with a 400 error, so keep only one. The `""` fallback is also wrong: an empty string does not count as leaving the field out, and it fails with a 400 error. Drop the key when there is no role to send.

**`working_directory` contains "..".** This is the absolute sandbox path where the built-in tools start, and it allows no ".." segment. Its limit is 1024 printable ASCII characters. Write `/mnt/data` directly. Here an empty string would be harmless: like null, it selects the default, `/mnt/workspace`.

**`path` uses a template variable.** A `sandbox_path` resource refers to something the sandbox already holds. Its required `path` must be absolute, fit in 1024 printable ASCII characters, and contain neither ".." nor a template variable such as `{session_id}`.

**`title` may be too long.** This optional human-readable label holds up to 500 characters.

```python
body = {
    "agent": agent_id,
    "title": ticket_text[:500],
    "working_directory": "/mnt/data",
    "resources": [{"type": "sandbox_path", "path": "/data/input"}],
}
if config.get("role_arn"):
    body["role_arn"] = config["role_arn"]
```